**Replay with an edited copy: revising a sent `user` message**

A replay sends your own copy of a conversation as a new create request (`"thread": {"type": "create"}`) on the Claude Messages API's message threads beta, header `message-threads-2026-08-12`. Beyond error recovery, it is how an earlier message gets changed. The async tools procedure for a response that you leave out calls for changing the `user` message you sent last. A later request on the existing thread can't do that, as threads are append-only. Apply the change to your local history first, then replay the edited history so that a new thread starts from it.